**A quick check that a managed profile applied to Claude Desktop**

After deploying Claude Desktop on third-party (3P), which runs the app with third-party inference, an administrator can look at whether the settings on a managed device can still be changed by hand. Normally they can't, and a read-only view helps confirm the deployment. Being able to edit them is normal when the profile was intentionally limited to app-behavior keys. The place to look is the in-app configuration window, found under **Developer → Configure Third-Party Inference…**.